An operations manager at an accounting firm is drafting an internal guide. She wants the exact names of what Claude can call when staff work with a client's accounts or with attached files. The Intuit Accountant Suite connector, which brings QuickBooks client books into Claude, lists its tools by name, a tool being an individual operation that the connector offers. Five account tools share one prefix: `accounts_balances`, `accounts_create`, `accounts_get`, `accounts_search` and `accounts_update`. Five attachment tools share another: `attachments_begin_upload`, `attachments_upload`, `attachments_link`, `attachments_search` and `attachments_delete`. The prefixes give her guide two tidy groups. She should note that `attachments_begin_upload` and `attachments_upload` are separate tools, and that each group has its own search tool, `accounts_search` and `attachments_search`.